**Q: I've gotten decent at writing prompts for Claude on Azure, but my agent still feels limited. Is there a session from Anthropic on what to do next?**

Yes. "Claude in Microsoft Foundry: Tool Integrations in Practice" is an on-demand webinar on claude.com that starts from the premise that a single well-crafted prompt only gets an agent so far. It shows how to take agents further with the tool integrations available for Claude in Microsoft Foundry hosted on Azure. The session builds workflows from scratch, and it covers the setup choices that matter most and how to get them right from the start. The featured speakers are Amanda Wong, Applied AI at Anthropic, and Haoran Cheng, Product Manager at Microsoft.